# What can change in a running Claude Fable 5.2 conversation

A conversation with Claude Fable 5.2 has parts that should stay fixed once it begins and parts that can move. Two different consequences are in play: a 400 error and a lost prompt cache.

**Fixed parts.** The `system` value, the `tools` list, and earlier messages should be left alone. Claude Fable 5.2 returns a 400 error for any request that fails its prefix check, and a stored conversation resumed after one of those three has been altered can fail it. Removals count as much as additions: deleting a line from the system prompt, or from the notes and rules an agent carries, belongs in a fresh conversation, as does rewording a tool description.

**New instructions.** Guidance can still be updated midstream without editing history. One route is to write the instruction into the newest turn. The other is to append a system message to the conversation, which works only where mid-conversation system messages are available.

**Effort.** The effort level, which controls the amount of thinking, tool calls, turn time, and tokens, can also vary within one workflow. A developer might sketch and revise a plan with Claude Fable 5.2 at `medium`, then raise the level for the lengthy stretch that runs unattended. Two mechanisms exist:

| Mechanism | Prompt cache | Notes |
|---|---|---|
| Per-message effort | Kept | Beta; needs the `mid-conversation-output-config-2026-07-01` header; not offered on every platform |
| New top-level `effort` on the next request | Cached messages can be invalidated | Fallback where per-message effort is unavailable |

A per-message change is not limited to a single turn. It stays in force until a later change replaces it, so a session raised for unattended work remains raised until it is lowered again.